A partner reading a draft timeline grumbles that too many entries ask her to confirm privilege, including several she can clear at a glance. She wonders why the tool leans so cautious.

The caution is deliberate in the `/chronology` skill of Anthropic's litigation-legal plugin. When sources are mixed or not yet screened (the B-mixed privilege posture), any entry marked `priv: flag` (confidently or likely privileged, or uncertain) or `priv: review` (no call could be made) also gets this inline marker so counsel sees it during review:

`[SME VERIFY: privilege status]`

The skill's rationale is that the two mistakes differ in cost. Under-flagging waives privilege, which it calls a one-way door. Over-flagging is corrected by counsel in review, a two-way door. Its instruction is "Prefer the recoverable error." The partner clears the unneeded flags as she reviews.